**Q: I've enabled the Agent Platform API in my GCP project. How do I actually get the Claude models turned on so Claude Code can use them?**

Enabling the API is only the first step. Claude models on Google Cloud's Agent Platform (formerly Vertex AI) need a separate access request, which you make in the Agent Platform Model Garden at https://console.cloud.google.com/vertex-ai/model-garden. Search there for "Claude", pick the models you want Claude Code to call, such as Claude Sonnet 4.6, and request access to each of them. Then wait for approval, which may take 24-48 hours, so file the request a day or two before you plan to start working.